**Q: Token counting in Rust. Is there a method for it?**

Yes, the Anthropic Rust SDK puts it on the messages resource as `count_tokens`. Call `client.messages().count_tokens(...)` with a `MessageCountTokensParams` value, await it, and you receive a `MessageTokensCount`. Behind the method is the endpoint `POST /v1/messages/count_tokens`, which is separate from the `POST /v1/messages` endpoint that `create` and `create_stream` use. Note that the params type differs as well: those two methods take `MessageCreateParams`, whereas token counting has its own `MessageCountTokensParams` struct.